To replace the 10-minute default for Claude API requests, a Python developer first decides how much detail is needed. If one limit is enough, a float in seconds does the job, as in `anthropic.Anthropic(timeout=20.0)`. If connecting, writing and reading should each have a value, the Anthropic Python SDK takes a more granular object in the same argument, and that object is `anthropic.Timeout`:

```python
client = anthropic.Anthropic(
    timeout=anthropic.Timeout(60.0, read=5.0, write=10.0, connect=2.0),
)
```